`stop_reason`, read as `result.message.stop_reason`, separates complete answers from incomplete ones among the `:succeeded` results of a Message Batch in the Claude Ruby SDK. The `:succeeded` type alone can't do that, because it also covers replies that were refused and replies that were cut off.

```ruby
client.messages.batches.results_streaming(batch.id).each do |entry|
  result = entry.result
  next unless result.type == :succeeded
  puts "[#{entry.custom_id}] #{result.message.stop_reason}"
end
```

Inspect the printed value before treating a reply as a full answer.